**Q: Could someone paste a minimal working example of batching a PDF question to Claude in Python? I learn faster from code.**

This submits a one-entry batch to the Message Batches API with `claude-opus-5-6`, assuming `pdf_data` already holds the base64-encoded PDF:

```python
import anthropic

client = anthropic.Anthropic()
message_batch = client.messages.batches.create(
    requests=[
        {
            "custom_id": "my-first-request",
            "params": {
                "model": "claude-opus-5-6",
                "max_tokens": 1024,
                "messages": [
                    {
                        "role": "user",
                        "content": [
                            {
                                "type": "document",
                                "source": {
                                    "type": "base64",
                                    "media_type": "application/pdf",
                                    "data": pdf_data,
                                },
                            },
                            {"type": "text", "text": "Extract 5 key insights from this document."},
                        ],
                    }
                ],
            },
        }
    ]
)
```

Every item in `requests` pairs a `custom_id` with `params`, and `messages` holds a user message with the PDF and the question. Append more items for more documents. Processing is asynchronous, so results are retrieved after it ends.